Enterprise Graph is a component of Glean, the context platform for enterprise AI listed in the Claude Marketplace. It connects company knowledge with the people, projects and decisions behind that knowledge. Glean's listing presents it under the heading "Ground AI in company context" and says these connections help Claude understand how work gets done.